**An earlier Claude Fable setup carries over**

Turning on retention to use Claude Fable has an effect on later work with Claude Opus 5.6. On Amazon Bedrock, an account in that state that lacks zero data retention confirmation has its Claude Opus 5.6 prompts and responses retained too. The reason is scope: apart from any project that has its own setting, what you enabled applies across the AWS account in every region where you set it. That control is Bedrock's data retention setting.